The `examples/gateway/gcp` directory of the anthropics/claude-code GitHub repository holds reference deployment artifacts for running Claude Gateway on Google Cloud (GCP). In this setup the upstream is Agent Platform, the Google service formerly called Vertex AI. The directory's README describes the files as "a working example rather than a supported production deployment" and tells users to adapt them to their own environment. The contents are a `setup.sh` script, a `Dockerfile`, a `gateway.yaml.example` config template and a `terraform/` directory.